`dotnet add package Anthropic.Aws` installs C# support for Claude Platform on AWS, the Anthropic-operated way to use the Claude Developer Platform with SigV4 authentication, AWS IAM access control and AWS Marketplace billing. With the package in place, the client is constructed as `new AnthropicAwsClient()`. The service requires an AWS region and a workspace ID, which can be supplied through `AWS_REGION` and `ANTHROPIC_AWS_WORKSPACE_ID`.

```csharp
var client = new AnthropicAwsClient();
```